Two quiet jobs at a print shop's proofing service ended differently. The worker left the first after about a minute, yet it stayed with the second for ten. The developer suspects a broken timer.

The service uses the `ant` CLI worker for a `self_hosted` environment in Claude Managed Agents (beta), and the thing to check is each session's stop reason. The `--max-idle` flag, `60s` by default, sets how long the worker waits while a session is idle. Idle time with a `requires_action` stop reason does not count toward it, so a session in that state can outlast the limit.

What happens at expiry depends on the command. `ant beta:worker run`, which handles a single claimed session, exits. `ant beta:worker poll`, which claims work from the queue, moves on to the next work item.